**`requires_action` as a session stop reason (Managed Agents, Python)**

`requires_action` is the `stop_reason.type` on a `session.status_idle` event that keeps a turn open in the Python reference tool loop for Claude Managed Agents (beta; Python 3.11+, `anthropic` 2.19.0+), so the loop goes on answering tool calls. Every other stop reason sets `done` and empties the pending calls. Three later event types switch `done` back off.

```python
case "session.status_idle":
    done = event.stop_reason.type != "requires_action"
    if done:
        calls.clear()
case "session.status_running" | "user.message" | "user.define_outcome":
    done = False
```